**Troubleshooting: a Slack workspace or channel is missing from the Claude Tag API**

*Applies to the Claude Tag API (beta, Claude Enterprise organizations only).*

**Symptom: a list filtered by Slack IDs returns `404`.**
There are two causes. The first is ownership. Your organization owns a workspace and its channels only while the connection that an organization owner made in claude.ai is active, and the API answers identically for an unowned workspace and a nonexistent one, so the status alone won't tell you which you hit. Check the ID and the connection. The second cause is an Enterprise Grid workspace that isn't set up, meaning Claude Tag holds no settings record for it. Connecting a Grid sets up at most 200 of its workspaces, and it does so shortly after the connection, not at the same instant.

**Fix for an owned workspace with no record.**
Two events create the record: Claude's first use in that workspace, or your first Set Up Slack Channel request for one of its channels. That request is the only endpoint that can set up a workspace. There is also no endpoint for removing a workspace.

**Symptom: the filtered list is empty.**
The request succeeded, but nothing is set up under the IDs that you sent. For a channel shared across a whole Grid, try the Grid's ID, because the channel might be stored there.

**Symptom: List Slack Channels shows fewer channels than Slack does.**
This is expected. Channels get an API ID and a place in the lists only after setup. Slack remains the place to enumerate every channel in a workspace.

A lookup with all its Slack ID filters that returns exactly one item confirms that the channel or workspace is set up.